A graduate student is building a Python search tool over his lab's protocol notes. His first attempt at asking Claude to sort the results ran the question and the documents together in one paragraph, and he wants tidier wording to start from.

The Claude Academy course on Claude with Google Cloud's Vertex AI provides a template for re-ranking, the step in which Claude reorders candidates from a hybrid vector and BM25 search:

```
You are about to be given a set of documents, along with an id of each.
Your task is to select the {k} most relevant documents to answer the user's question.
Here is the user's question:
<question>
{query_text}
</question>
Here are the documents to select from:
<documents>
{joined_docs}
</documents>
```

He fills `{k}` with the number of results wanted, `{query_text}` with the question, and `{joined_docs}` with the candidate documents and their ids. The template then closes by specifying a JSON response format.